Closing the month, a controller discovers that no commit was completed in TRES Finance near the last day of the period. A commit is a snapshot of the data that was collected. The Asset Balances - Archives report uses those snapshots and requires one at or near the target date, so it cannot supply her month-end figures.

Historical Balance Format (API type `HISTORICAL_BALANCE`) can, because it reconstructs balances at any past date and does not depend on a commit existing at that date. She gets it by exporting Asset Balances with Time Capsule enabled. The report catalog of `tres-report-advisor`, a skill in the TRES Finance plugin for Claude Code, makes it the default recommendation for most "historical balance" questions. Its listed uses are month-end close without a prior commit, auditor balance confirmation and ad-hoc historical lookups.